**How to run one Claude chat without memory**

Memory is the Claude apps feature that saves context from your chats and carries it into later conversations. You can leave it on for your account and switch it off for one chat on the web, Claude Desktop, or the latest version of Claude Mobile. In that chat Claude doesn't draw on what it remembers about you, doesn't search your past chats, and adds nothing to memory. The chat is still kept in your chat history, and on paid plans, where chat search is available, Claude can find it when searching from other conversations.

The choice has to be made before the first message. Once the chat has started, the setting is fixed, and the only way to get a different setting is to start a new chat.

*On the web and Claude Desktop*

1. Start a new chat.
2. Click "+" in the message box.
3. Click "Memory" to turn it off for this chat.
4. Send your first message.

A crossed-out memory icon then appears beside the chat title. A chat with memory on has no icon.

*On Claude Mobile*

1. Start a new chat.
2. Tap "+" next to the message box.
3. Turn off the "Memory" switch, tapping "More" first if the switch isn't visible, and close the sheet.
4. Send your first message.

The switch remains in the "+" menu afterward (under "More" in some versions), but it is locked. It shows the chat's setting and can't change it.

*Projects and voice mode*

The same steps apply inside a project. A project chat that begins with memory off uses neither your memory nor the project's own memory. For a voice conversation, turn memory off first and then tap the voice button.